Before approving a new plugin for his team, a platform engineer wants to know exactly which operations the AI agent will call when someone asks about automated test results.

For the testdino-runs skill, part of the TestDino plugin in anthropics/claude-plugins-community, the description names five TestDino tools:

- `list_testruns` finds the relevant run.
- `get_run_details` covers one specific run.
- `list_testcase` and `get_testcase_details` serve deeper failure analysis.
- `debug_testcase` supplies historical debugging context for a failing test.

A sixth tool appears in the skill's preferred flow without being in that list: `health`, which is called first if the `projectId` is not known. The engineer's inventory for this skill therefore has six names, the five that the description includes plus `health`. The plugin reaches a team's test data through the TestDino MCP server.